An SMS bot for a bus company can only send whole messages, so partial text is useless to it. Its maintainer hears that Claude Managed Agents can stream replies piece by piece and worries that her client now has to stitch fragments together to avoid losing words.

No stitching is required. The piece-by-piece text comes from event deltas, a beta feature (header `managed-agents-2026-04-01`) that previews a reply through `event_start` and `event_delta` events. These previews are a best-effort display aid. A client that ignores them still receives a complete, correct session event stream, because every reply is delivered as a buffered `agent.message` after its model request completes.

She can leave `event_deltas[]` off the stream URL, since previews are opt-in for each connection. If a connection does opt in, her code may skip both preview types and send the SMS when the buffered `agent.message` arrives.